Three people at a warehouse-robotics company look at a newly created Claude Platform workspace for a maintenance-log summarizer. The CTO can already manage it, the accountant can already see its billing, and the developer who is meant to build the feature has no access.

Role inheritance explains the difference. Organization admins such as the CTO automatically receive Workspace Admin access to all workspaces. Organization billing members such as the accountant automatically receive Workspace Billing access to all workspaces, and that role cannot be assigned manually. Organization users and developers inherit nothing here, so an admin must explicitly add the developer to each workspace. The default workspace is different: it has no member list, and access follows the organization role.

On Claude Platform on AWS and Claude Models on Google Cloud (Anthropic managed), members aren't assigned, because cloud IAM controls API access.